**Questions and answers on two-axis scoring**

These answers describe the Optimization Function Selection skill in Anthropic's bio-research plugin, which has scientists assess a project's impact on two axes suited to its type.

*How is a score recorded?*
In the self-assessment of the skill's Impact Assessment Document, each axis gets Low, Medium or High. Specific evidence, comparable projects or benchmarks, and key PubMed papers support the score. An overall check asks three things: whether the project scores on at least one axis, has strong justification, and aligns with the user's values. A plot of the two axes places the project among reference projects.

*Can a project be weak on one axis and still matter?*
Yes. The skill's BLAST example, a case of technology development, is only LOW-MEDIUM on how critical it is, being helpful but rarely essential. It is VERY HIGH on how widely it is used, since virtually all molecular biologists use it. The skill concludes that such extreme breadth produces enormous cumulative impact, and it offers the line "Enables rapid sequence comparison across all biological databases."

*What are the scores compared against?*
Near the end of the document, a table lists type, X-score and Y-score for the user's project, two benchmarks and one alternative. Three action items follow it: strengthening the X-axis score or argument, strengthening the Y-axis score or argument, and aligning communication with key stakeholders.

*Where do the scores go in a grant?*
They go in the Broader Impact section. The skill advises naming the evaluation framework there explicitly, presenting the two-axis assessment, and backing the score on each axis with evidence.